The lead-finder skill's guide, in Anthropic's Small Business plugin, says an Ideal Customer Profile should leave out anything the owner can't act on; "Companies with strong internal culture" is its example of something that is not a targeting criterion. The guide also limits the profile to five criteria, because every additional filter shrinks the result set geometrically. In its words, "Five is usually enough to find look-alikes; eight finds nobody."